# Troubleshooting: no Claude Managed Agents session gets a sandbox on GKE 1.37.2-gke.1325000

**Symptoms.** On a cluster running the `cma-sandboxes` Helm chart, sessions neither get nor resume a sandbox. `kubectl api-versions` still prints both `v1alpha1` and `v1beta1` of the Agent Sandbox API. The log of the dispatcher (the `cma-dispatcher` Deployment) contains `failed to convert object version` and `connection refused`.

**Cause.** Each of the four Agent Sandbox types (`sandboxes.agents.x-k8s.io`, plus `sandboxclaims`, `sandboxtemplates` and `sandboxwarmpools` in `extensions.agents.x-k8s.io`) records the versions its objects were stored as. Kubernetes never drops `v1alpha1` from that record by itself, and GKE 1.37.2-gke.1325000 cannot update a type that still lists it. Inspect one type:

```sh
kubectl get crd sandboxes.agents.x-k8s.io -o jsonpath='{.status.storedVersions}'
```

**Before fixing.** Establish whether the empty patch (`--type=merge -p '{}'`), which stores an object as `v1beta1`, reached every object in every namespace on 1.36.3-gke.1767000 or a later 1.36 version. A finished run is one where all lines ended in `patched (no change)`.

**If it did,** a cluster administrator runs this cluster-wide change once:

```sh
for type in sandboxes.agents.x-k8s.io sandboxclaims.extensions.agents.x-k8s.io sandboxtemplates.extensions.agents.x-k8s.io sandboxwarmpools.extensions.agents.x-k8s.io; do
  kubectl patch crd "$type" --subresource=status --type=merge -p '{"status":{"storedVersions":["v1beta1"]}}'
done
```

GKE retries its update roughly once a minute, and it has finished when `kubectl api-versions` shows `v1beta1` alone.

**If it did not,** ask Google Cloud support before running the command. Kubernetes accepts it without checking how objects are stored, and it could make every object of an affected type unreadable. After GKE removes `v1alpha1`, an object stored that way cannot be read or deleted, and a cluster-wide listing of its type fails.